Context, batch ID, params: Go calls that look up a Claude message batch follow that three-part shape. Developers with no options to set may be tempted to stop after the ID, but the Go SDK for the Message Batches API still wants the final struct, left empty.

```go
batch, err = client.Messages.Batches.Get(ctx, batch.ID, anthropic.MessageBatchGetParams{})
```

Each method has its own struct type: polling with `Get` uses `anthropic.MessageBatchGetParams{}`, and reading output with `ResultsStreaming` uses `anthropic.MessageBatchResultsParams{}`.